Amara, who supports an accounting software team on Windows laptops, turned on a Claude Desktop setting meant to keep Claude from reading files beyond the project it's working in. A developer then reported something odd in a Code session: Claude's own file-reading tool stayed within the project, yet a shell command printed a file from another folder.

The setting is `blockReadsOutsideWorkingDirectories`, and this is how it behaves where the Code session sandbox doesn't run. That covers Windows, Linux without the `bubblewrap` and `socat` packages, and the configuration where `allowedEgressHosts` contains `*` with `allowedWorkspaceFolders` unset. In those places the key still confines Claude's file tools. It hides no files from shell commands, though, and only some commands need approval.

Amara can keep the key for the file tools, but on these Windows laptops she can't count on it to keep files away from the shell.